Certificate errors and all other errors get different treatment when a new Claude Enterprise MCP tunnel pod on Helm shows `Init:Error` or `Init:CrashLoopBackOff`. For the certificate kind, review what causes `tls handshake failed`. For the rest, fix the value that the message names and apply the change. The message itself comes from the container called `check`, whose log you print with `kubectl -n mcp-tunnel logs <pod> -c check`.